**Which of our agents are able to launch workflow runs on self-hosted Claude Managed Agents? I assumed only the ones whose definition explicitly enables it.**

It works the other way around. Any agent whose multiagent type is `multiagent_20261001` has dynamic workflows unless its definition turns them off. Dynamic workflows, currently in beta, let an agent write a script that starts many agents and combines their results, and your server runs the script in the background as a workflow run.

Such an agent also doesn't wait for a request: it can start a run without anyone asking for one. To find the agents this applies to, list your agents and look for that multiagent type. An agent's owner can switch workflows off in the agent's workflow settings.